Version 10 and later of the `Anthropic` package on NuGet are Anthropic's official C# SDK for the Claude API. The same name meant something else at versions 3.X and below, when it was used for the community-built tryAGI SDK. That community SDK has since moved to its own package, `tryAGI.Anthropic`, so a project that wants to continue with the former client has to update its package reference to that name.